`tool_choice={"type": "any"}` in the Claude API makes `claude-haiku-5-5` call a tool even when the input is small talk or gibberish. The Python SMS chatbot in the Claude Cookbook "Tool choice" notebook (published May 15, 2024) showed both cases. For "Hey there! How are you?", Claude Haiku 5.5 replied through `send_text_to_user`, the tool that texts the user. For a nonsense message, it called that tool again with a text asking what the user needed help with. The forced setting is rejected with a 400 by Claude Opus 5.5, Claude Sonnet 5.5, and Claude Fable 5.1.